Each Friday, Ravi reads through a few hundred Claude outputs from an invoice tool, ticking those that state the expected total or mention the right vendor name. The checks are purely mechanical.

This is a fit for code-based grading, described in the Claude Cookbook recipe "Building evals" (March 3, 2024). It uses standard code, mostly string matching and regular expressions, to grade a model's outputs. Two versions are common: checking for an exact match against an answer, and checking that a string contains one or more key phrases. Ravi's totals suit the first and his vendor names suit the second.

The recipe's exact-match grader in Python compares the output with the golden answer, the expected reference:

```python
def grade_completion(output, golden_answer):
    return output == golden_answer
```

Many evaluations do not allow this style of grading, but Ravi's checks do.